**`name` and `title` in MCP metadata**

`name` and `title` serve different audiences in Model Context Protocol (MCP) types such as `PromptReference` (schema version 2026-07-28). `name` is intended for programmatic or logical use. The optional `title` is intended for UI and end-user contexts, written to be understood even by people unfamiliar with domain terminology. When `title` is missing, `name` should be displayed. `Tool` is the exception: its `annotations.title`, if present, should take precedence over `name`.

```ts
interface PromptReference {
  name: string;
  title?: string;
  type: "ref/prompt";
}
```